**`claude-opus-5-6` at a glance**

`claude-opus-5-6` is the identifier for Claude Opus 5.6, a Claude model that Anthropic built for knowledge work and for agentic coding that runs over long stretches. Its thinking settings, effort settings, and tool choice settings are the ones Claude Opus 5.5 takes. Matching settings don't guarantee a drop-in swap, however: several other changes, among them a data retention requirement and stricter schema checks, can break code written for Claude Opus 5.5.